Tomasz maintains a podcast show-notes generator in Go that runs on his laptop, in CI and in a container. He wrote a helper that reads the Claude API key from the environment and threads it through three packages, and he wonders whether that plumbing is needed.

With the Anthropic Go SDK it isn't. When no key option is given, the client's key defaults to `os.LookupEnv("ANTHROPIC_API_KEY")`. Setting the `ANTHROPIC_API_KEY` environment variable in each place and calling the constructor with no arguments is enough:

```go
client := anthropic.NewClient()
```

If one deployment holds its key somewhere else, he can supply it explicitly with `option.WithAPIKey`, from the `github.com/anthropics/anthropic-sdk-go/v2/option` package:

```go
client := anthropic.NewClient(
	option.WithAPIKey("my-anthropic-api-key"),
)
```

The environment variable is the default, used only when that option is absent.